The value `experimental-claude-tag-2026-10-21` is what the example request for attaching a Claude Tag Bundle to Slack passes in the `anthropic-beta` header, and `2026-10-21` is what it passes in `anthropic-version`. Authentication in that request is `Authorization: Bearer $ANTHROPIC_API_KEY`. The version and beta headers are both listed as optional for Attach Bundle, the beta Claude API endpoint at `POST /v1/organizations/claude_tag/bundles/{bundle_id}/targets`.